Remote Control and cloud sessions in Claude Code each have a check to run before you leave a long task. For Remote Control, which keeps the session on your machine, make sure the computer will stay on, then open the session in the Code tab of the Claude app. For a cloud session, which starts from a fresh clone of the repo, check for local work first:

```
git status
```

Push what the task needs, then start the session with `claude --cloud` followed by a description of the task.